Who gets told when a credential is about to run out? The on-call developer for a parking-garage help bot assumes the whole team does, but a colleague created the bot's Claude credential.

Anthropic emails the creator of a Developer API key before it expires, provided the key lasts at least 3 days. That notice goes to the colleague, and a key made with the 3 hours or 1 day preset falls short of the threshold.

The on-call developer has two ways to check dates directly. The API keys table in the Claude Console shows each key's expiration. For automation, the Admin API reports each key's `expires_at` on List API Keys and Retrieve API Key. Reading that field on a schedule lets the team rotate a key before requests start returning a 401 `authentication_error`.